Marisela maintains an instruction package for the coding agent on her logistics team. Over several months she pasted in everything she knew about their shipping system, including customs rules, returns and warehouse quirks. Now, when someone asks for a simple label reprint, the agent wanders off checking customs codes.

Her package is an Agent Skill, a set of instructions written in a `SKILL.md` file, and it has become too comprehensive. In Agent Skills, piling in coverage can do more harm than good for two reasons. The agent has trouble picking out the parts that matter, and instructions unrelated to the current task can send it down unproductive paths. The customs detour is the second problem in action. Marisela should trim the skill so that a label reprint no longer comes with directions meant for other jobs.